**Covering what engineers actually ask**

Engineers ask an internal agent how to do something, what owns something and why a metric changed. A Claude Cowork prompt covers these by quoting one question of each kind:

```
Build an internal "ask anything" agent for engineers. When someone asks "how do I get a staging API key," "what owns the orders table," or "why did deploys slow down last month," find the answer across our systems, cite the source, and tell them who to ask if you're not sure.
```

The three types are a how-to, an ownership lookup and a metric why, and the technique is giving an example for each question type.